The 1M token context window had two different statuses on the Claude API as of March 13, 2026, depending on the model. For Claude Opus 4.6 and Claude Sonnet 4.6 it was out of beta and offered at standard pricing; requests over 200k tokens worked automatically and no beta header was required. For Claude Sonnet 4.5 and Claude Sonnet 4 it remained in beta.